With the measuring money nearly gone, the developer of a ski resort conditions bot on the Claude API assumes the final checks must be skipped. A measured latency search, which weighs many speed changes on an eval, holds back funds for the final re-run when the plan is priced. Budget or time falling to what was held back is one way the search ends. A second is meeting the target: a user who is present is told and asked whether to go on, with "stop here" recommended, while an unattended search stops searching. A third is finishing the plan, which means every lever in it has a measurement and both the sweep (model, effort and thinking together) and the combinations have run. In all three cases the closing stages still run, from choosing the two results through the final re-run.